**Our preserved-thinking test suite for the Claude API is all green. That proves the integration never changes history, right?**

It proves less than that. A clean run has no error and no `prefix_binding_mismatch` entry, the reason recorded when content before a thinking block has changed. That tells you only that the blocks checked, in the sessions you ran, were valid.

In these situations a pass tells you nothing:

- The session contained no thinking blocks.
- Your code strips out all thinking before sending.
- The model doesn't have preserved thinking.
- You left off the beta header `thinking-binding-controls-2026-08-01`, and the model might let failing blocks through with no error.

Rule out each of these before you rely on the result, and remember that sessions you didn't run remain untested.